The reach of a Claude Tag Bundle credential is set by where its Bundle is attached. A Bundle holds credentials for outside services and is attached to Slack channels or workspaces. In any of those places, each person who can work with Claude can have Claude use the credential. For that reason, the secret that you store should carry only the access that Claude needs at the service. This warning applies when you add credentials with the Claude Tag API, which is in beta and open only to Claude Enterprise organizations.